**Q: My Google Drive tools are set to Needs approval, yet Claude created a file with no prompt. Isn't that setting a guarantee?**

It isn't when **Permission mode** is **Auto**. In that mode, Claude can use a Google Drive connector tool marked **Needs approval** without asking you, unless an automated check flags the action as risky. New conversations can start in **Auto**, so you may have been in it without choosing it. The check isn't perfect either: it can miss risky actions. In Cowork, selecting **Skip all approvals** takes away even that check. To be asked about each change, switch **Permission mode** in the message box to **Manual** (it can also read **Manually approve**) before making the request. On Team and Enterprise plans, Claude can still ask before a change even in **Auto**.